`client.messages().batches().create()` is one of the create methods that the Anthropic Rust SDK (beta) retries under narrower conditions than its general rules. For these methods, a retry happens in only two cases: after a 429 Too Many Requests response, or when the SDK can't connect. The restriction exists to avoid creating duplicate resources.